# Diagnosing the Research Desk: a decision guide

This guide covers failures in the Research Desk workshop, the Claude Managed Agents exercise in `research-desk` of Anthropic's anthropics/cwc-workshops repository. Start from the point where the desk stopped working.

**Does Setup report the credential or EDGAR identity as missing?** Both values are read from the server's environment. Set `ANTHROPIC_API_KEY` and `EDGAR_IDENTITY` in `.env.local`, then restart `npm run dev`.

**Does saying hello do nothing?** Look at TODOs 1–2, the stubs that send the `user.message` event and connect the event stream. One of them is not yet doing its job, and the dev-server log will show the TODO error. Restart the dev server after filling them.

**Does provisioning stop at the skill step?** The upload folder name must match the `name` in the SKILL.md frontmatter, which is `edgartools-sec-data`. The frontmatter also needs a lowercase hyphenated `name` and a non-empty `description`.

**Does an analyst session fail immediately?** The usual causes are the EDGAR identity, since the SEC rejects anonymous requests, or networking. Open the session through its Console link and read the first error event.

**Is a scorecard absent from the table?** Its session did not produce a valid `scorecard.json`. The dispatch card shows the failure, and the session link shows what the analyst actually did.

**Does the head of research go silent after dispatching analysts?** The orchestrator in the app's server is what answers the head's tool calls. Confirm that TODO(workshop-7) is implemented and that the dev server stayed up. A server restart re-checks for unanswered dispatches.